By default, an allow rule for `status.example.com` in a Claude Tag Bundle lets through only `GET`, `HEAD`, and `OPTIONS`, and unmatched requests to that host are refused. Take the rule away, and the decision passes to whatever entries and credentials remain and to the environment, Claude's sandbox, which might accept those refused requests. The same can happen when a block rule is removed. For that reason, deleting a domain entry of either kind through the beta Claude Tag API (Claude Enterprise organizations only) can widen Claude's access.